Setting up testing for a repository, and confirming that its app starts, are both steps that can be done from a conversation. The Claude marketplace listing for Qlane describes these two abilities as part of what the Qlane connector offers, alongside running the app and testing it in a real browser.